**What do I put in history after a tool call when thinking is on?**

*Experienced with tool loops, new to thinking. I'd normally save just the tool call to `messages` and then add the result. Does that carry over?*

Save the entire response. In a Claude Messages API tool loop with thinking, the full `response.content` goes into `messages` as the assistant message, and it goes in before the tool result. With the Python SDK:

```python
# Send the response back whole, thinking blocks included
messages.append({"role": "assistant", "content": response.content})
# results is your list of tool_result blocks
messages.append({"role": "user", "content": results})
```

Passing `response.content` straight through returns the thinking blocks (the blocks that hold Claude's reasoning) exactly as you received them. That matters because the API responds with a 400 error if the loop edits or rebuilds them.